While a slow custom tool runs inline, a simple C# client for Claude Managed Agents (beta) stops consuming the session's event stream. Waiting inline for an approval has the same effect. Both follow from the shape of the basic loop, which finishes answering the current call before it takes the next event. Give such work a separate task, so that reading continues. The loop in question is the one that enumerates the raw-response stream:

```csharp
var events = client.Beta.Sessions.Events;
using var stream = await events.WithRawResponse.StreamStreaming(session.ID);
await foreach (var e in stream.Enumerate())
{
    // start slow tools and approvals in their own tasks here
}
```